**Order of operations: agent first, session second**

Every Claude Managed Agents session points at an agent, and that agent has to exist before the session starts. In the Ruby SDK the session call takes an `agent:` value built from the existing agent's ID, as shown here, so there is nothing to pass until an agent has been made. When the agent is created in Ruby code, the required opening call is `client.beta.agents.create()`, made once during setup and kept out of the request path.

```ruby
session = client.beta.sessions.create(
  agent: {type: "agent", id: agent.id, version: agent.version},
  environment_id: environment.id
)
```